A team benchmarks its bug-report classifier every quarter and wants each round to be comparable with the last. The test harness calls the Claude API with `claude-haiku-4-5`, picked because it was quick to type.

That short name is an alias. On the Claude API, the Claude 4.5 models have shorter aliases in addition to their dated IDs, and each alias resolves to the most recent dated snapshot for its minor version. Anthropic's guarantee that the underlying model stays constant covers model IDs. Aliases fall outside it.

For repeatable runs, the harness should name the snapshot itself:

```text
claude-haiku-4-5-20251001
```

The alias suits code that is meant to follow the newest Claude Haiku 4.5 snapshot. Similar-looking names from the 4.6 generation and later, such as `claude-sonnet-4-6`, are a different case: they are pinned model IDs.